**What's the checklist when `workers_polling` never rises above zero?**

In Claude Managed Agents (beta), `workers_polling` in the work queue stats counts self-hosted workers that polled in the last 30 seconds. If it stays at 0, go through each case that matches your worker.

First, for a worker that uses an environment key, verify that both `ANTHROPIC_ENVIRONMENT_KEY` and `ANTHROPIC_ENVIRONMENT_ID` are set on the worker host.

Second, for a worker you wrote yourself, verify that its polls for work carry the `Anthropic-Worker-ID` header. The count includes only workers that send it, so a custom worker without the header is left out of the number.

The field is named `workersPolling` in Java and PHP, and `WorkersPolling` in C# and Go.